Wanting to be helpful, a new contributor to Anthropic's Rust SDK writes code that tidies the order of a user's request and rejects an unsupported image format before anything is sent. The repository's CLAUDE.md (anthropic-sdk-rust) asks for neither. A client library sends what the caller passed: it doesn't hoist, merge, reorder, default or drop parts of a request the caller built.

Validation is left to the API, which rejects media types, lengths and formats it doesn't support and gives the caller an actionable error. A client-side check is for something the API never sees, such as the size of a local file. If the client needs a cap for its own safety, that cap has to be configurable. Her reordering code and her format check both come out of the patch.